**Bedrock clients and the bearer token**

The Bedrock clients of the Anthropic SDKs already sent their API key as a bearer token before the releases for Claude API version `2026-10-21`, which move the standard clients from `X-Api-Key` to `Authorization: Bearer`. The clients and settings concerned are:

- Python: `AnthropicBedrockMantle`
- TypeScript: `apiKey` in `@anthropic-ai/bedrock-sdk`
- C#: `ApiKey` in `MantleAwsClientOptions`
- Go: `APIKey` in `bedrock.MantleClientConfig`
- Java: `apiKey` on the `BedrockBackend` and `BedrockMantleBackend` builders
- PHP: `Anthropic\Bedrock\MantleClient`
- Ruby: `Anthropic::BedrockMantleClient`